Prices from $0.10 / $0.50 per million input / output tokens sit far below the $10 / $50 charged for Claude Fable 5.1, yet the model at that starting price has the same 1M context window, 128K synchronous max output and June 2026 knowledge cutoff. It uses adaptive thinking, and its default effort on the Claude API is `medium` where Claude Fable 5.1 uses `high`. This model is Claude Haiku 5.5.